"Pick a primary scaffold first" is an instruction in the English language arts (ELA) reference of Anthropic's `k12-lesson-differentiation` skill, which tiers existing lessons for teachers. After the primary scaffold is chosen, a second one is added only when it contributes a genuinely different mode of support; the example given is a visual organizer paired with a linguistic frame. When the second scaffold would have the student do the same mental work as the first, the instruction is to drop it.